**The `sub` condition in a Claude Tag trust policy**

The `identity.anthropic.com/agents:sub` condition is the one thing in a Claude Tag AWS role's trust policy that restricts the role to your organization, since all organizations' tokens have the same issuer and audience. Its wildcard stands in for the agent ID at the end and nothing else; never place one before `/agent/`. Leave the prefix condition under `StringLike`, as `StringEquals` on the prefix never matches.

```json
"StringLike": {
  "identity.anthropic.com/agents:sub": "wimse://identity.anthropic.com/org/<your organization ID>/agent/*"
}
```